When a self-hosted Claude Managed Agents server sends its model calls through a model gateway that you operate (`inference.provider` set to `gateway`), adopting a model newer than the server's release follows the ordinary routine. Under this provider each model gets an entry in the settings, whether it's old or new. Put the newer model in `model_map` like the others, then restart the servers.